**When a streamed turn starts or switches the message it answers**

Two moments in Claude Agent SDK streaming can be marked on a stream event: the start of a turn, counted from its first non-ping event, and a change in which message the turn is responding to. Claude Code marks them, subject to certain conditions, by setting a field named `user_message_uuid`. Python developers can't read it from stream events, because the field is not exposed on the Python SDK's `StreamEvent` wrapper.